An auto-repair chain's diagnostic agent asks another Claude model for a second look at hard cases. The developer sends an update that names a newer main model and nothing else, and the API answers with a 400 error.

One cause worth checking is the pairing. In Claude Managed Agents (beta), that second model is the agent's advisor, and the agent's model and the advisor's model must form a valid pair after the update. If they don't, the API rejects the request with a 400.

When the current advisor doesn't pair with the new model, the developer changes the advisor's model in the same update that changes the agent's model. The advisor setting sits in the agent's `multiagent` block, and how much of the block to send depends on its type, so he retrieves the agent first and reads that type.